ToolUniverse is an ecosystem for building AI scientists and AI agents for science. These agents work with researchers to generate hypotheses, turn the hypotheses into executable research plans, run scientific tools, and continually update their analyses, instead of producing one-off summaries. Claude connects to ToolUniverse through an MCP integration, available as a desktop extension in the Claude Desktop App.